During a code review, Dmitri's teammate proposes adding a wrapper tool to their event-planning agent so that venue and catering lookups get grouped. Dmitri checks the logs first and sees that Claude already asks for both lookups in the same turn.

That observation settles it. The wrapper is the batch tool pattern from the Claude Cookbook recipe of March 5, 2025, a meta-tool that bundles several invocations of other tools for client code to unpack and run together. The pattern is optional. When Claude already returns all the tool calls an application needs in one assistant turn, a batch tool isn't needed. Parallel tool use is on by default in the Claude API, and in the recipe's own recorded run, `claude-sonnet-5-5` called `get_weather` and `get_time` together without one. The pattern is aimed at prompts or models where calls arrive one at a time and add round trips.